A product manager at a media startup must choose a model for article summaries and wants a side-by-side comparison, including what happens when responses are allowed to run longer. Her engineer is working from the summarization evaluation in Anthropic's claude-cookbooks repository, which uses the Promptfoo evaluation tool.

The place to set this up is the providers section of `promptfooconfig.yaml`. That section configures different Claude versions and their settings. Because of that, the evaluation can test across multiple models, or test with varying parameters such as different `max_tokens` values or effort settings. To answer the manager's question, the engineer edits the providers section to list the Claude versions and settings she wants compared, then runs the evaluation.